**Telemetry, tool, and folder settings on an SSH host**

In a Claude Desktop SSH remote session, where Claude Code runs on a remote host, these groups of managed settings reach the host:

* Telemetry: `disableEssentialTelemetry` and `disableNonessentialTelemetry`
* Tools and permission modes: `disabledBuiltinTools`, `builtinToolPolicy`, `autoModeEnabled`, and `disableBypassPermissionsMode`
* Files and folders: `allowedWorkspaceFolders` and `blockReadsOutsideWorkingDirectories`

Both file and folder settings are evaluated on the host rather than on the user's device. A host with its own Claude Code managed settings gives those precedence over the Claude Desktop policy.